**Q: I'm new to this. My agent already lets the model read files. What's the easiest place to tell it which Agent Skills exist?**

Put the list in the system prompt. Add the skill catalog (each skill's `name`, `description` and the `location` of its `SKILL.md` file) as a labeled section, and precede it with brief instructions on how to use skills.

Of the two common placements, this one is the simplest and the more broadly compatible. It works with any model that has access to a file-reading tool, which matches your setup. The other placement embeds the catalog in the description of a dedicated skill-activation tool, and that option is cleaner when an agent has such a tool. Both approaches work.